# Worked Example: Matching Requests to the Voluum Plugin's Tools

Consider a marketer who tracks ad campaigns in Voluum, the performance-marketing tracking and analytics platform, and who has added the Voluum plugin from the Claude marketplace. The connection uses the marketer's own Voluum OAuth login, and the plugin acts for the marketer against the live Voluum API.

**Reviewing performance.** The marketer starts by asking, in ordinary language, for a report and then for a breakdown of it. The listing says the plugin can run and break down reports, and that it can query campaigns, offers, landers and traffic sources. Managing automation rules and optimizing paid-traffic campaigns are covered by the same natural-language description.

**Adding many items.** Next the marketer has a batch of new landers and a batch of new offers to enter. Two tools (named actions available to Claude) on the listing are for bulk creation with CSV, the comma-separated values format: `bulk_create_landers_csv` and `bulk_create_offers_csv`.

**Changing many items.** Later, existing entries need edits. Three CSV tools are named for bulk updates: `bulk_update_campaigns_csv` for campaigns, `bulk_update_landers_csv` for landers and `bulk_update_offers_csv` for offers.

**Other tools for the same objects.** Landers, offers and campaigns also appear in a group of six tools named in the pattern `any_..._created`, as `any_lander_created`, `any_offer_created` and `any_campaign_created`. The remaining three in that group are `any_affiliate_network_created`, `any_flow_created` and `any_traffic_source_created`.